`Request:` and `Manifest params:` are two blocks in the Claude for Office add-in's error paste, the text copied from its connect-failed screen. Both use the same snake_case key names, so they can be diffed directly. The claude-for-msft-365-install plugin's `debug` command reads a difference as a sign that the user typed override values into the form, and a match as a sign that the manifest values went through unchanged. Under `Manifest params:`, the `m` key is the version tag, for example `unified-1.0.0.11`. A tag below the last uploaded version means the user is on a stale manifest.